**How MCP results signal freshness and shared caching**

To poll less, a Model Context Protocol (MCP) client needs a hint about how long a response stays fresh; `ttlMs` supplies it in milliseconds. Whether a shared intermediary may cache the response is decided by `cacheScope`, set to `"private"` or `"public"`. The specification revision of 2026-07-28 required both on the results of six methods: `resources/read`, `resources/list`, `resources/templates/list`, `prompts/list`, `tools/list` and `server/discover`. They work alongside `listChanged` notifications as a complement. SEP-2549 grouped the two fields in a new interface named `CacheableResult`.